Two Claude features share one grammar pipeline and therefore one set of data retention terms: tools marked `strict: true` (strict tool use) and responses constrained by a JSON schema (structured outputs). For both, what you send as a prompt and what Claude writes back go unstored, while the schema stays in a cache for as long as 24 hours after it was last used. Covered Models are subject to restrictions. Claude Platform labels this arrangement "qualified" eligibility for zero data retention, abbreviated ZDR.